**Connecting stored credentials to a Managed Agents session**

After creating a vault (an Anthropic-managed store of secrets) and adding credentials to it, a developer using the Claude Managed Agents beta needs a way to link it to a session. That link is made on the session, by naming the vault in `vault_ids`. A vault holding a static bearer token for an MCP server, for example, is attached to a session through this parameter.